**EFS setup planning on Claude Platform**

Setup for Enterprise Frontier Safeguards (EFS), in beta, asks an approved Claude Platform company for choices that it should make in advance. There are three:

1. Whether to accept the EFS terms.
2. How each organization is used, either internal use or customer use. The answer follows real use and the definitions in the EFS setup guide.
3. Which organizations to link to the company or create.

These come before starting setup in the Verification Portal, since some setup choices, including linking and **Customer use**, can't be undone by the company itself.